Expect that APIs might change if you build a Swift app that calls Claude through Apple's Foundation Models framework right now. The framework's support for server-side language models was introduced in the OS 27 betas, and the package targeting that API is itself in beta on the Claude API. That package is Claude for Foundation Models, and the warning about changes applies for the duration of its beta.